Draft the X, escalate, get more facts, watch and wait, something else: these five options are the default branches of a decision tree offered to a lawyer at the end of a clinic intake. They are not fixed. Claude is instructed to tailor them to whatever the skill has just produced, treating the defaults only as a place to begin. The instruction comes from the client-intake skill of the legal-clinic plugin in Anthropic's claude-for-legal repository.